# Worked example: which model does a Claude Code teammate run on?

Setting: Claude Code with the experimental agent teams feature enabled, where a lead session spawns teammate sessions. The environment has `CLAUDE_CODE_SUBAGENT_MODEL` set to `opus`, and no allowlist blocks any model. The user could let Claude decide the team size from the task, but states the size and model instead:

```text
Spawn 4 teammates to refactor these modules in parallel. Use Sonnet for
each teammate.
```

Claude Code goes down this list and stops at the first entry that applies:

1. The model the spawn prompt names for that teammate.
2. The `model` of the subagent definition the teammate was spawned from, with `inherit` meaning the lead's model.
3. `CLAUDE_CODE_SUBAGENT_MODEL`, unless its value is `inherit`.
4. The lead's current model.

**As written:** the four teammates run on Sonnet, because entry 1 matches.

**With an installed mod that sets a model in its `agent.spawn` hook:** the mod's model takes the place of entry 1.

**With "Use Sonnet" removed and no subagent definition:** entry 3 supplies `opus`.

**With `CLAUDE_CODE_SUBAGENT_MODEL_FORCE=1`** (Claude Code v2.1.257 or later): entries 1 and 2 are skipped, so the teammates get `opus` despite the prompt. Had `CLAUDE_CODE_SUBAGENT_MODEL` been unset or `inherit`, they would take the lead's current model.

Effort follows the model choice. A teammate that ends up on the lead's model inherits the lead's effort level by default. For teammates in split panes, that has held since v2.1.186; earlier versions did not pass the lead's session effort to them.